**Archive Session on Claude Platform on AWS**

On Claude Platform on AWS, the Managed Agents Archive Session endpoint (beta) lives at the regional host `aws-external-anthropic.$AWS_REGION.api.aws`. The curl example signs the POST with `--aws-sigv4` and supplies the AWS access key ID and secret through `--user`. It also sends a session token in `x-amz-security-token` and a workspace ID in `anthropic-workspace-id`.

```bash
curl https://aws-external-anthropic.$AWS_REGION.api.aws/v1/sessions/$SESSION_ID/archive \
    -X POST \
    -H 'anthropic-version: 2026-10-21' \
    -H 'anthropic-beta: managed-agents-2026-04-01' \
    --aws-sigv4 "aws:amz:$AWS_REGION:aws-external-anthropic" \
    --user "$AWS_ACCESS_KEY_ID:$AWS_SECRET_ACCESS_KEY" \
    -H "x-amz-security-token: $AWS_SESSION_TOKEN" \
    -H "anthropic-workspace-id: $ANTHROPIC_AWS_WORKSPACE_ID"
```